AI Fluency for Scientists (beta), a Claude Academy course, is divided into six sections. In order, they are: Lay the groundwork; Give AI the context and goals it needs; Build good habits for working with AI; Learn to work agentically; Find the edge of Claude's evolving capabilities; and Set benchmarks for the progress that matters to you.